**Go/no-go checklist for a ZDR change window on Amazon Bedrock**

Use these gates when finishing setup of an AWS account that will give eligible end customers zero data retention (ZDR) on Claude. Gates 1 to 6 repeat in each AWS region in use, and they apply only to accounts that have ZDR.

1. **Claude Fable.** No-go if the account or project serves it. The mode `none` can block Claude Fable, so leave the mode alone and contact the Anthropic account team. With Enterprise Frontier Safeguards, ask that team before changing the mode.
2. **Model check.** For every other model, send AWS's "Check a model's effective mode and allowed modes" request on `bedrock-mantle`. A model is usable with ZDR when `allowed_modes` includes `none`. If it doesn't, keep the mode and contact the account team.
3. **Rollback value.** Record the present mode so that it can be set again. On `bedrock-runtime`:

   ```bash
   aws bedrock get-account-data-retention --region us-east-1
   ```

4. **`bedrock-runtime`.** Set the mode:

   ```bash
   aws bedrock put-account-data-retention --mode none --region us-east-1
   ```

5. **`bedrock-mantle`.** Send the "Set account-wide data retention in a specific Region" request from AWS's data retention guide with the mode `none`. Then change every project that has its own mode, since a project's mode overrides the account's.
6. **Models that the check missed.** Send each a test request. After a `ValidationException` about the retention mode, restore the recorded mode and contact the account team.
7. **Cutover.** Get the Anthropic account team's confirmation that ZDR is on. Only then move eligible end customers' traffic to the account, with each one's user profile ID in the request body. End customers aren't told that ZDR applies before that.